The founder of a small company, Farid, resells another firm's AI tool. He asks outside counsel whether a business of his size and kind is even the sort that an AI law reaches.

Two items in the research framework of the reg-gap-analysis skill cover his question. The skill is in the ai-governance-legal plugin of Anthropic's claude-for-legal repository, and it has Claude research each operative AI regime before looking for gaps.

The first item is scope, meaning who is covered: provider or builder, deployer, distributor, or user, along with any sectoral carve-outs. The second is applicability thresholds, which can rest on revenue, user count, headcount, compute, model category, or the size of the affected population. Farid's counsel would therefore look at both his role and his numbers under each regime. If a regulation clearly does not apply, the skill has Claude say so directly.